Forwarding a vendor contract review to the vendor, or sharing it in an open channel, takes it outside the privilege circle and can both waive privilege and breach the NDA. The review is built from terms that are typically confidential under NDA, may be privileged in its own right, and carries the same status as the underlying contract. A notice to that effect, ending "Mark, store, and route accordingly," follows the role-dependent work-product header atop each report from the `/vendor-ai-review` skill of the ai-governance-legal plugin in anthropics/claude-for-legal.